content-accessibility-review is one of the Agent Skills in the Content Writer Skills - Automations.app plugin for Claude. It examines both written and visual content, looking at whether the wording is accessible, how headings are used, whether links are descriptive, whether equivalent text is present and whether instructions are understandable. The skill performs this review without claiming formal compliance.